**Obtaining an `env_...` ID from Ruby code**

An identifier that begins with `env_` names a Claude Managed Agents environment, and it is the value given to `environment_id` when a session is started. To provision a cloud environment with limited networking that allows package managers and MCP servers, Ruby code calls `client.beta.environments.create` and reads `environment.id` from the result:

```ruby
client = Anthropic::Client.new

environment = client.beta.environments.create(
  name: "my-dev-env",
  config: {
    type: "cloud",
    networking: {type: "limited", allow_package_managers: true, allow_mcp_servers: true}
  }
)
environment.id # env_...
```